Elli Rader, Chief Revenue Officer of the AI-native engineering firm Blank Metal, told Anthropic in a customer Q&A that "for a small company, Claude is a structural advantage." She gave two reasons. Work such as data analysis, forecasting or research that used to take days now gets done in minutes. Repetitive tasks that once needed someone's full attention can run in the background, and in her account this frees people up for higher-leverage work.